Rafael is porting a live-output agent from Python to TypeScript for his company's web team. His Python code checked incoming messages against a class, and he is hunting for the class of the same name in the TypeScript package.

The two Claude Agent SDKs name this wrapper differently. When partial messages are enabled, each raw Claude API streaming event arrives inside the `event` field of a wrapper object. Python calls that wrapper `StreamEvent`, imported from `claude_agent_sdk.types`. TypeScript calls it `SDKPartialAssistantMessage`, and it carries `type: 'stream_event'`.

So the Python check

```python
from claude_agent_sdk.types import StreamEvent

if isinstance(message, StreamEvent):
    event = message.event
```

becomes this in TypeScript:

```typescript
if (message.type === "stream_event") {
  const event = message.event;
}
```

In both languages the `event` field holds the raw API event, so the logic that inspects it carries over once the outer check is translated.